**Q: I turned on TLS termination in srt and my compiled Bun app now throws at startup. What's going on?**

The `network.tlsTerminate` option of Anthropic Sandbox Runtime (srt) needs Node, or Bun 1.4 or later. It requires an `http.Server` that serves a connection passed to it with `emit('connection')`, which Bun's does only from 1.4. On an older Bun, `SandboxManager.initialize` throws before starting anything and names the runtime it found:

```
tlsTerminate needs Node, or Bun 1.4 or later (this is Bun 1.3.13)
```

A program made with `bun build --compile` runs on the Bun that built it, so rebuild it with Bun 1.4 or later. Without `tlsTerminate`, nothing changes on any runtime.